**A chat helper marketed only to architects**

A startup sells a chat helper for architects. It runs on Claude, and the marketing talks only about floor plans and materials. In practice a subscriber can ask anything and sees Claude's answer as written. The founder assumes that a narrow audience makes the product a limited one.

On Claude Platform, where each offering is classified as promptable or non-promptable by what end customers can do, this is a general-purpose assistant, and it is promptable. The classification holds even when the assistant is built for one profession. Two behaviors identify it: end customers can ask anything, and they get Claude's answers as written. Since the architects' helper does both, the founder should classify it as promptable regardless of whom it is sold to.